"Withdraw from course" is the option that removes a course from a learner's enrolled list in Claude Academy, Anthropic's free learning site at academy.claude.com. It is found on the page of the course itself. Choosing it doesn't erase any work: the learner's progress is kept. If the same person enrolls in that course again later, Academy resumes from the point where they left off.